To keep a Claude Code plugin's setting values and their human-readable explanation together, the plugin-dev toolkit's plugin-settings examples put both in one markdown file. Values go at the top as YAML frontmatter, a block of keys fenced by `---` lines, while notes or instructions follow as ordinary markdown. Such a file is named after its plugin and stored as `.claude/<plugin-name>.local.md`; `.claude/my-plugin.local.md` is one sample path, and `.claude/experimental-features.local.md` is another, shown here in shortened form:

```markdown
---
enabled: true
experimental_mode: false
---

# Experimental Features Configuration

Experimental mode is OFF (stable features only).
```